Designing the credentials table for a museum audio-guide script generator, a backend developer marks every column as required. Inserts fail for museums that approved billing only, because the renewal expiry is missing.

For a `billing:attribution` connection in Claude Platform OAuth (beta), which bills a customer's Claude organization, the `authorization_code` and `refresh_token` grants both return four fields:

- `access_token`, the connection's access token.
- `token_type`, with the value `Bearer`.
- `expires_in`, the seconds until the access token expires, at most `3600`.
- `scope`, which is always `workspace:inference` and not the scope that the app requested.

`refresh_token_expires_in` is different. It gives the seconds until the `refresh_token` expires and is absent when there is no `refresh_token`, as happens when the customer didn't approve `offline_access`. That column must allow empty values, and the stored `scope` can't be used to tell what the app asked for.